A healthcare software company is switching its developers from Amazon Bedrock to Microsoft Foundry. Sam, who handles the rollout, changed the provider centrally and assumed the old Bedrock model names on each computer would disappear along with it.

They stay. The Enterprise Admin Console sets the provider for Claude Code on its **Connection** page, but three settings in a computer's managed settings persist beside the console: `model`, `fallbackModel`, and `modelOverrides`. The console connection doesn't clear them, so a computer can end up connected to one provider while still naming models for another.

Sam opens the managed settings and checks all three. Wherever the model names belong to a different provider than the console's connection, he removes them, which here means every Bedrock name. Names that already match the console's provider can remain in place.